Suppose you have suspended an end customer's account and also want to drop a `trial_cohort` metadata key from their Claude Platform user profile. One request does both. Setting `account_status` to `"suspended"` inside `external_user_details` records the suspension, and an empty string for the metadata key removes it. In the Anthropic Python SDK, with the `uprof_` ID in `profile_id`, the method is `client.user_profiles.update`:

```python
client = anthropic.Anthropic()

profile = client.user_profiles.update(
    profile_id,
    external_user_details={"account_status": "suspended"},
    metadata={"trial_cohort": ""},
)
```